User approval comes before the fixes in one Claude plugin's audit of Google Analytics 4 (GA4). Besides running 58 checks on a GA4 property and scoring them, the plugin repairs what it can once the user approves, as its marketplace listing describes it. The listing promises only the fixes that the plugin can make, not a fix for everything. This plugin is GA4 Audit by Markifact.